For the Anthropic-managed form of Claude Models on Google Cloud, a Go application provides a workspace ID, through either the `ANTHROPIC_GOOGLE_CLOUD_WORKSPACE_ID` environment variable or the `WorkspaceID` config field. The field is part of `googlecloud.ClientConfig`, which is passed with a context to `googlecloud.NewClient(ctx, cfg)`. That beta client is found in the Anthropic Go SDK package `github.com/anthropics/anthropic-sdk-go/v2/googlecloud`.